**The working folder for a new-role intake in Claude Cowork**

The working folder is a folder on your machine that you point Claude Cowork at. For a new-role intake, drag the role spec template, the leveling guide, and the team charter into it. Cowork reads from the folder during the intake and writes the finished spec back to it. Because the template and leveling guide sit there, "our standard format" and the level definition mean the same thing for every manager who runs the intake.